**Q: The Windsor.ai for Social Ads plugin is marked "Verified." That means Anthropic built it, doesn't it?**

No. The plugin is made by Windsor.ai. "Verified" is its developer tier in the Claude marketplace, and the marketplace defines the term this way: "Verified plugins come from developers whose identity Anthropic has verified." The label therefore tells you that Anthropic has verified who the developer is, while authorship stays with Windsor.ai. If you are looking for the plugin by category, Windsor.ai for Social Ads is listed under two of them, Marketing and APIs.